**The manufacturer's manual as evidence in breakdown diagnosis**

Claude for Manufacturing, a plugin in Anthropic's claude-plugins-official GitHub repository, includes a skill called breakdown-diagnosis that helps work out why a machine has stopped. The plugin is published as a reference implementation and is not actively maintained or monitored. The skill's reference file, `evidence-sources.md`, names five kinds of evidence in order of value: free-text close-out notes, the sensor window, maintenance history, photos, and finally the manufacturer's manual.

Fifth place does not mean that the manual says little. The reference file pictures it as a PDF stored in a document library, one that contains exactly what is needed and is still never opened during a breakdown. Three kinds of content are named: troubleshooting trees keyed to fault codes, tolerances, and specified procedures. A fault code here is the code that the machine itself is displaying.

The skill gives Claude a short instruction for using the manual. Claude is to take the fault code shown by the machine, match it to the troubleshooting tree that the manufacturer wrote, and cite the page. A pointer to the manual as a whole falls short of that instruction, because the citation is meant to be at page level.

One further rule settles which figure to trust when the manual gives a number. In the words of the reference file, "A manufacturer's stated tolerance beats an inference every time." Where Claude could infer a tolerance and the manufacturer has already stated one, the skill has Claude rely on the stated value.